**One Run of close-month, in Sequence**

The close-month skill in Anthropic's small-business plugin links three skills into a single month-end chain. A run unfolds as follows.

**Step 1: the close.** The month-end-prep skill receives the target month and reconciles the ledger against every connected payment processor. It returns a reconciliation table, a profit-and-loss (P&L) narrative, and a close packet made of an XLSX file and a one-page PDF. It also returns the flagged items: uncategorized transactions, suspicious duplicates and missing receipts.

**The pause.** The sign-off in month-end-prep's own Step 6 stays in force. The owner must triage each flagged item, or explicitly skip it, before anything downstream runs.

**Step 2: the forecast.** After sign-off, cash-flow-snapshot refreshes the 30/60/90-day forecast using the newly closed numbers rather than raw ones.

**Step 3: the publication.** The report-builder skill takes the P&L narrative and packet from Step 1 along with the forecast from Step 2. Its output is one merged close packet, with the chat summary delivered first and the workbook second. The instruction to Claude is "Merge, do not staple," so the packet has a set reading order: what the month was, what the books say, what the next 90 days look like off those books, and what is still open.

**The following month.** The report definition is saved in Step 3, which lets the next close publish the same pack without the owner describing it again.